# Worked Example: "Your browser doesn't support gallery view"

Suppose a developer reports that a Zoom Meeting SDK Web app displays "Your browser doesn't support gallery view". This example works through the report with the "Web: SharedArrayBuffer and Gallery View" reference from the partner-built Zoom plugin for Claude.

**Matching the symptom.** The message is one of three signs that the reference associates with missing cross-origin isolation, the browser state reported by `crossOriginIsolated`. The other two are the error "SharedArrayBuffer is not defined" and degraded performance on certain machines or browsers.

**Asking the diagnostic questions.** The reference supplies three, and the developer in this example answers them as follows:

- Client View (CDN) or Component View (npm)? The app uses Component View.
- Served over HTTPS? It is.
- Does the browser report `crossOriginIsolated === true`? It does not.

**Checking the headers.** The third answer points toward the headers that isolation requires, the COOP/COEP headers. The developer finds them on the HTML response and considers the check finished. The reference's debug checklist asks for more, since the required headers are to be verified on all relevant responses, meaning JS and WASM as well as HTML. The developer inspects those responses and adds the headers where they are absent.

**Handling what remains.** Assume that one group of users reaches the app through an enterprise proxy and that their environment cannot be isolated. The reference covers this case, along with incompatible embeds. For those users the developer treats gallery view and HD features as best-effort and makes the app fall back gracefully.